A build engineer at a game studio ships fixes to an in-house add-on every week. She wants her Go pipeline to publish each new release to the studio's Anthropic organization and then print the release history.

The Anthropic Go SDK covers both steps with `client.Organization.Plugins.Versions`, the sub-resource for a plugin's versions. `New` creates a version by sending POST to /v1/organizations/plugins/{plugin_id}/versions and returns `*anthropic.PluginVersion`. `List` sends GET to that same path and returns `*pagination.PageCursor[anthropic.PluginVersion]`, a page of versions.

```go
// body is an anthropic.OrganizationPluginVersionNewParams
version, err := client.Organization.Plugins.Versions.New(ctx, pluginID, body)

history, err := client.Organization.Plugins.Versions.List(
	ctx, pluginID, anthropic.OrganizationPluginVersionListParams{},
)
```

In both methods, the string that follows the context is the plugin ID.